**To save memory, can I keep only the last few messages locally while a Claude message thread is running, and pull the rest from the server if I need it?**

No. Message threads (Messages API beta `message-threads-2026-08-12`) keep the conversation on the server briefly, but no API lists or reads a thread. When you send the `thread` field yourself instead of using the SDK's thread helper, your own copy is the only material a replay can be built from. A replay means resending the full conversation in a new thread once the old one can't be continued, for example because it expired 5 minutes after its last request. In Python, hold everything in one list and send `history + new_messages` on each replay:

```python
from anthropic.types.beta import BetaMessageParam

history: list[BetaMessageParam] = []  # the whole conversation
```